`Speed` is a type name that occurs in two namespaces of the Anthropic C# SDK for the Claude API, just as `MessageCreateParams` does. `Anthropic.Models.Messages.Speed` goes with non-beta calls made through `client.Messages.*`. `Anthropic.Models.Beta.Messages.Speed` goes with beta calls made through `client.Beta.Messages.*`. The beta version has no `Beta` prefix in its name, unlike `BetaMessage`.

```csharp
using NonBetaSpeed = Anthropic.Models.Messages.Speed;   // client.Messages.*
using BetaSpeed = Anthropic.Models.Beta.Messages.Speed; // client.Beta.Messages.*
```

`NonBetaSpeed` and `BetaSpeed` here are local C# aliases, not SDK types.